**How to switch to the Intuit QuickBooks plugin in Claude**

These steps follow the Claude changelog of December 7, 2026. They apply to someone who has been using the older Intuit QuickBooks connector in Claude and wants to move to the new Intuit QuickBooks plugin.

1. **Check availability.** The Intuit QuickBooks plugin is available in the US. It is offered on every Claude plan, and it runs on web and desktop.
2. **Add the plugin.** Find the Intuit QuickBooks plugin in Plugins and add it.
3. **Connect an account.** Link your Intuit account to the plugin.
4. **Carry over existing work.** Once you have switched, move your automations and skills over, as the changelog advises.
5. **Remove the old integration.** Disconnect the older Intuit QuickBooks connector.

With the plugin in place, you can catch up on your books in Claude. That work covers three activities: categorizing transactions, matching those transactions with invoices and bills, and reconciling your accounts with your bank statements.

Accountants have an additional option called Intuit Accountant Suite. It is a separate plugin from the Intuit QuickBooks plugin, and it is in beta in the US. An accountant adds it from Plugins, the same place in Claude where the QuickBooks plugin is found.